Priya manages software for a regional theatre company. The production staff have asked to connect Claude to their Superhuman Docs workspace, and before she agrees she wants a count of the operations involved and a sense of how they group.

The Claude marketplace listing for the Superhuman Docs plugin names 24 tools, meaning the individual operations that the plugin offers to Claude. Most of them carry a prefix that shows what they act on: three begin with `document_`, four with `page_`, four with `content_` and ten with `table_`. Those four groups account for 21 tools. The other three are general tools outside those groups:

- `tool_guide`
- `name_match`
- `url_convert`

The listing gives the tools by name only, so Priya's inventory can record the 24 names and their grouping across documents, pages, content and tables.